**Q: We built a Claude Desktop extension that looks up orders in our internal database. I'd love for staff to have that one and not install any others. How do I set that up?**

Combine two controls that Claude Team and Enterprise plans offer for desktop extensions: upload and the allowlist, which is the list of extensions members may install.

1. Upload your extension in **Organization settings > Connectors**.
2. Add it to the allowlist.
3. Turn on the allowlist.

Members then install the order lookup extension from the directory in Claude Desktop. They can't install other extensions from the directory or any extension from an `.mcpb` file. Add yours to the list before turning the allowlist on. The allowlist alone doesn't fully control what runs on a computer, and it doesn't guard against someone tampering with local MCP files after installation.